**Q: I'm new to this. Is there a way to look up an existing Managed Agents agent on Amazon Bedrock from Terraform?**

Yes. The Anthropic Terraform provider, installed from the source address `anthropics/anthropic`, has a data source named `anthropic_beta_bedrock_agent`. It retrieves a Managed Agents `agent` on Amazon Bedrock. You need to supply just one argument, `agent_id`, a String holding the unique identifier of the agent you want.

```hcl
data "anthropic_beta_bedrock_agent" "example" {
  agent_id = "<agent ID>"
}
```

The provider is public beta software, and Anthropic warns that breaking changes may require updates to your configuration as development continues.